**Scrolling wide tables and folding sections with view-only access in Claude Docs**

Readers with view-only access to a doc in Claude Docs can still scroll a wide table with the arrow keys and fold a section under its heading. Where a doc has buttons beside headings, each shows up only once focus arrives, and Space or Return (Enter on Windows) then collapses or expands the section. The key that visits these stops is Tab, which also lands on links, video play buttons, and mentions of other docs or of a doc's tabs.